**Can I just rerun the job to recover the workflow?**

*I couldn't get the dynamic workflow from yesterday's Claude Managed Agents run. My plan is to have the agent do the same task again and then print the workflow. Same agent, same task, so same workflow, surely?*

No. In Claude Managed Agents (beta), a new workflow run comes with a new workflow, so whatever the agent prints afterwards describes the second run and not yesterday's. Never have the agent repeat the work as a way of retrieving an earlier workflow.

To understand yesterday's run, use what it left behind: phase names and descriptions in `workflow_run.created`, each thread's first input (`agent.thread_message_received` on that thread's stream), and `system` on the thread's `agent` where the workflow defined that agent. None of these takes a paid turn.